**Correcting Claude while it is still working**

Marisol maintains a booking site for a dance studio. She asked Claude to tidy the date handling, and halfway through she saw it editing the old calendar module that she plans to delete. She assumed she had to wait for it to finish and then undo everything.

She is working in the Code tab of the Claude desktop app, which runs Claude Code with a graphical interface, and there Claude can be redirected at any point. She has two options. Clicking the stop button interrupts Claude immediately. Typing a correction, such as "leave the old calendar module alone," and pressing **Enter** sends the message without stopping the running action. Since Marisol wants those edits to end right now, the stop button fits. The Code tab requires a Pro, Max, Ultra, Team, or Enterprise subscription.